**Q: I'm reading video frames with OpenCV and want to push them into a Zoom meeting as a fake webcam on Windows. Can I hand the `cv::Mat` data straight over, or does it need converting first?**

It needs converting. The Zoom plugin's "Send Raw Data (Virtual Camera & Microphone)" guide for the Zoom Meeting SDK on Windows, in the anthropics/knowledge-work-plugins repository, turns each OpenCV frame from BGR (blue, green, red) into YUV420, also called I420, before the frame is sent. OpenCV does this in one call to `cv::cvtColor` with the `cv::COLOR_BGR2YUV_I420` code:

```cpp
cv::Mat yuv;
cv::cvtColor(bgrFrame, yuv, cv::COLOR_BGR2YUV_I420);
```

Here `bgrFrame` is your source frame and `yuv` receives the converted image. The guide's examples then send the bytes of `yuv`, read as `(char*)yuv.data`.